**Parsing raw events while debugging is wearing me out. Can a colleague and I just open a browser and see what a Claude Managed Agents session is doing?**

Yes. Each session gets a live trace view in the Anthropic Console, where tool calls and messages appear in real time. Print its URL right after you create the session. In TypeScript:

```ts
const session = await client.beta.sessions.create({
  agent: agent.id,
  environment_id: environmentId,
});
console.log(
  `https://platform.claude.com/workspaces/${workspace}/agents/sessions/${session.id}`,
);
```

Here `agent` is an agent you created earlier and `environmentId` identifies your environment. Set `workspace` to the workspace that your API key belongs to. The literal value `default` is right only if the key belongs to your organization's Default workspace; any other workspace needs its own ID in that position.